**Haiku 3 is gone. Replacement?**

Claude Haiku 4.5. When Anthropic retired Claude Haiku 3 on April 20, 2026, it recommended Claude Haiku 4.5 as the upgrade. The retired model's ID was `claude-3-haiku-20240307`, which is the string to search for in your code, environment variables, and configuration files.

Retirement meant that the model stopped answering on the Claude API: from April 20, 2026, all requests to `claude-3-haiku-20240307` returned an error. Any call that still names that ID needs to be moved to Claude Haiku 4.5.